**One rule for dozens of channels**

An IT administrator wants Claude to use the company's product names consistently everywhere in Slack. She has been pasting the same paragraph into the settings of each channel and has many left.

Claude Tag (Claude in Slack) has two fields in its admin settings for standing rules across many channels. **Workspace instructions** reach every channel in one workspace. **Slack instructions** reach every channel in all of Slack.

Ordinary channel members can't write these. An organization Owner can, and a Claude Tag admin can do so for a workspace. If the administrator is a Claude Tag admin, she enters the naming rule once under **Workspace instructions** for her workspace. To cover all of Slack, she asks an organization Owner to put it in **Slack instructions**. Each channel's own **Channel instructions** sit alongside these admin-set instructions, so channel-specific guidance can stay where it is.